The authorization step of Sign in with Claude (Claude Platform, beta) redirects the browser to `https://auth.claude.com/oauth/authorize` with the request's values in the query string. Three cases change it:

- To keep the URL's values out of the browser, send a pushed authorization request, which adds a request from the back end.
- To get a new ID token later, ask for a refresh token.
- When the user is already logged in to the product and is adding Claude as a login, start from a form, not a link.